ListEnvironments and CreateEnvironment share one path in the Claude Managed Agents beta, `/v1/environments`, and differ by method: `GET` lists environments and `POST` creates one. Adding an environment ID to the path gives three further operations on that single environment.

```
GET    /v1/environments/{environment_id}   GetEnvironment
POST   /v1/environments/{environment_id}   UpdateEnvironment
DELETE /v1/environments/{environment_id}   DeleteEnvironment
```

GetEnvironment returns the environment's details.